A property management company runs a tenant help assistant that calls Claude through Amazon Bedrock. The backend looks up passages from lease handbooks and maintenance guides, and the developer wants to hand those retrieved passages to Claude in a block type meant for search hits. An older internal note warns that this needs a beta opt-in, so the developer has held off.

The feature in question is search result content blocks, and the note no longer applies on Amazon Bedrock. Since November 21, 2025, search result content blocks have been available on Amazon Bedrock with no beta header required. A beta header is the value a request carries to opt in to a feature that is still in beta. The tenant assistant's Bedrock requests can include search result content blocks without sending such a header for them.